# Incident review: the summary was added, but nothing was removed

**Symptom.** A research agent on the Claude API used on-demand compaction (beta `compact-2026-09-04`) on a model with preserved thinking, meaning that replayed `thinking` blocks are checked against the conversation before them. Requests returned no error after compaction, yet the history had not shrunk.

**Cause.** The Python harness prepended the `compaction` block to the full history:

```python
messages = [{"role": "assistant", "content": [block]}] + history
```

The API can accept summarized messages re-sent after the block. The model then reads them twice, as summary and then verbatim, and on a model with preserved thinking the thinking in those messages and after them becomes invalid. Removing them is the developer's job.

**Fix.** On the first request after the block arrives, which adopts it, cut from the front exactly the messages that the compaction request carried:

```python
kept = history[len(compaction_messages):]
messages = [{"role": "assistant", "content": [block]}] + kept
```

The block leads as its own `assistant` message. The API would also take it as the first content block of the first kept message.

**Follow-up.** The team now runs `prefix_diff.py`, the script that compares captured requests, with two rules:

- Keep the separate-message form. The script compares against the earlier request by lining up on a kept thinking block present in both, and it checks kept turns only when the block is a message of its own.
- Capture the compaction request too. The script then checks that the dropped range is the messages that request carried. It also checks that request's `system` and `tools` against the conversation's, and compares the adopting request's `system` and `tools` against it.